**`openTelemetry(false)` on the Anthropic Java client builder**

`openTelemetry(false)` turns OpenTelemetry tracing off for the one Anthropic Java SDK client being built. It is the boolean form of the builder method that can also take an `OpenTelemetryOptions` object. The call is placed in the `AnthropicOkHttpClient.builder()` chain, after `fromEnv()` and before `build()`:

```java
var quietClient = AnthropicOkHttpClient.builder().fromEnv().openTelemetry(false).build();
```